A backend developer at a publishing company is writing code that reads the list of who is attached to a project. His first draft treats every result as a person, and a colleague reviewing it asks whether other kinds of result can turn up.

They can. In the Claude Compliance API, the project collaborators endpoint, `GET /v1/compliance/apps/projects/{project_id}/collaborators`, has a response type named `CollaboratorListResponse`, defined as one of four variants:

```
CollaboratorListResponse = User or Group or Organization or OrganizationRole
```

The endpoint lists users, groups, and organization-wide grants on a project, so code that expects only people covers one variant out of four. The developer's fix is to write a separate case for each: `User`, `Group`, `Organization` and `OrganizationRole`.